**Q: I tutor California bar takers. Where does the claude-for-legal bar prep skill expect crim and evidence rules to split from the national defaults?**

The `bar-prep-questions` skill in the Law Student plugin of Anthropic's claude-for-legal repository lists both subjects as common divergence areas.

For criminal law, it frames the split as common law versus the Model Penal Code (MPC) versus the state code. Its example is the CA Penal Code on murder degrees, felony murder scope and consent defenses.

On evidence, the contrast is between the Federal Rules of Evidence (FRE) and state rules. The skill says the California Evidence Code diverges materially, and it names four areas: hearsay exceptions, character, propensity in sex-offense cases, and privileges.